**Getting a Claude Code mod's band out of the way**

When a mod draws in the band above the Claude Code prompt and takes up too much of the terminal, the user can shrink it to a single row. From the keyboard, the sequence is Ctrl+X followed by Ctrl+A, and it works with focus in the prompt, in the band, or in a pane. With fullscreen rendering, a click on the `[-]` mark ending the band's first row has the same result. For different keys, the action to bind is `abovePrompt:toggle`.